spArxx.io, a blockchain timestamping connector in the Claude marketplace, separates tool access from account setup. Connecting it gives an AI access to the tools, but a human still provisions the account behind the connection. spArxx.io says the arrangement is deliberate, "since this registration only means something with a human behind it," and that it reflects the service being built for human creators.